**Q: So NRI's Claude reviewer just passes along every edit the model proposes, right?**

It does not. Nomura Research Institute's (NRI) document review system, built on Claude in Amazon Bedrock, filters out common AI mistakes, such as suggesting non-substantive changes. The system also makes use of earlier reviews: past review examples are stored in a database and used as few-shot examples, which are worked samples placed in the prompt. According to Anthropic's case study on NRI, the system matches human reviewer accuracy in identifying document issues. The documents it handles are complex Japanese texts with specialized terminology, such as financial documents.